The default template of the case-brief skill in the law-student plugin of anthropics/claude-for-legal closes with a citation check. It warns that the case cite, quoted language and any supporting authority were generated by an AI model and have not been verified, and it adds: "AI-generated citations are sometimes fabricated or misquoted." Students are told to look these items up on Westlaw, CourtListener or their school's research tool before relying on them in a brief, memo, outline entry or exam answer.